A session started by the 9:00 cron trigger is still working at 9:05, when a developer suspends the schedule. That session carries on. In Claude Managed Agents (beta), suspending a scheduled deployment blocks only the scheduled triggers that come afterward and does not stop sessions from prior deployment runs. The operation is called pause, written `client.beta.deployments.pause(deployment.id)` in the Python SDK. Afterward the deployment shows `{"type": "manual"}` in its `paused_reason` field.